**`license` and `compatibility` in `SKILL.md`**

`license` and `compatibility` are optional frontmatter fields that come from the Agent Skills spec, the open standard that Claude Code skills follow. `license` names the license covering the skill. `compatibility` states environment requirements, such as intended products or system prerequisites, in a string of up to 500 characters. Claude Code accepts both fields but doesn't act on either.

```yaml
---
name: my-skill
license: MIT
compatibility: Intended for Claude Code
---
```